**Q: We just rolled out training on skills and plugins for our Claude Enterprise staff. How would I check whether people started using them more, including the ones from Anthropic?**

Use the Analytics APIs. They report usage, meaning which plugins and skills members use and how often. The Plugins API is the wrong tool for this question, since its job is management: inventory, publishing, version selection, access control, file downloads and marketplace checks.

The difference matters most for Anthropic's own plugins. Plugins that Anthropic publishes are absent from the Plugins API inventory, yet the Analytics APIs do report their usage.